Wording in a system prompt can make `claude-sonnet-5-6` quicker to search the web, or more inclined to answer directly. When an application has to guarantee that a turn never exceeds a set number of searches, it needs a limit that is enforced. The Claude Messages API provides one as a key on the web search tool entry, shown here in Python with a cap of three:

```python
tools=[{"type": "web_search_20250305", "name": "web_search", "max_uses": 3}]
```

That key is `max_uses`, and it is absent from web search in Claude Managed Agents.